**Q: I allowed the whole `Bash` tool in Claude Code, so shell commands should never prompt me, even ones writing to credentials. Isn't that how it works?**

No. Claude Code 2.1.287 changed whole-tool `Bash` allow rules, meaning rules that allow the entire tool, so that they prompt for certain shell writes instead of running them. The same applies to allowing hooks, that is, hooks that approve the call.

The writes affected are those to files that Claude Code's file tools refuse outright: the Anthropic profile store and the host credentials file. From 2.1.287, a shell command that writes to either of them brings up a prompt even with your blanket `Bash` rule or an allowing hook in place.